An integration that deletes projects in the new projects experience for several organizations under one parent needs a Claude Compliance API key with a wide enough reach. Keys created at admin.claude.com have it, as do most older keys that work across all organizations: they can delete such projects in any organization under the parent. The narrower case, confined to the organization in which the key was made, is a Compliance Access Key created in claude.ai after June 2026.